**Printing only what Claude said from an agent run**

A TypeScript program that wants to print Claude's words, and skip system messages and tool results, has to filter the messages that the Claude Agent SDK's `query()` function yields. In the loop below, `q` is the value returned by `query()`:

```typescript
for await (const message of q) {
  if (message.type === 'assistant' && message.message) {
    const textContent = message.message.content.find((c: any) => c.type === 'text');
    if (textContent && 'text' in textContent) {
      console.log(textContent.text);
    }
  }
}
```

The words live in the `text` content block of a message whose type is `assistant`.